Once a single product brings in more than half of revenue, the overall trend is really the trend of that product, so Claude is instructed to identify it by name and the status is red. A top product holding 30% to 50% of revenue is yellow, and one below 30% is green. These adjustable defaults are the concentration thresholds in the product performance view of Anthropic's growth-pulse skill, part of the small-business plugin.